A bundle created in a connect dialog for Claude Tag's federated agent access holds the new connection but applies nowhere until places are chosen for it. The bundle is listed on the **Bundles** tab. There the admin adds places under **Where it applies** and clicks **Save changes**. As an alternative, the places can be chosen from the connector's page.